**Q: Claude Code edited my files and the result isn't what I expected. Has it messed up my git history, and how do I back out?**

Your git history remains untouched until you commit, so an edit you haven't committed hasn't altered it. To undo the change, use:

```
git checkout
```

The condition to remember is "until you commit." That makes the time before committing the moment to look over what Claude Code changed.

If you'd like to see edits before they're applied, switch to manual mode by pressing Shift+Tab until the status bar shows "manual mode on," or by choosing "Manual" in Claude Desktop's mode selector. Claude then shows a diff for each proposed change and lets you answer "No" to reject it.